**From doing a calculation to having a feel for it**

Being able to carry out a calculation is different from having a feel for it. For a learner in that gap, Claude can put an empty scatter plot directly in the conversation. The points come from the learner, who positions them, moves them by dragging, and sees how the fit responds. Claude Academy calls this example "Apply a formula as you learn it."